**I'm writing my first skill for Claude. Does Anthropic publish a blank file I can start from, and what's in it?**

Yes. The GitHub repository anthropics/skills includes a starter template at `template/SKILL.md`. A skill is a folder of instructions, scripts and resources that Claude loads dynamically for specialized tasks, and each skill in that repository is self-contained in its own folder with a `SKILL.md` file. The whole template reads:

```markdown
---
name: template-skill
description: Replace with description of the skill and when Claude should use it.
---

# Insert instructions below
```

It has two parts. At the top, YAML frontmatter (a block of metadata) sits between a pair of `---` lines and holds two fields, `name` and `description`. After it comes a Markdown body, marked by the placeholder heading "# Insert instructions below".